An agent loop written for the `computer_20251124` tool needs changes before it runs on Claude Mythos 5.2, unless it runs on Amazon Bedrock. Everywhere else, Claude Mythos 5.2 answers that tool type with a 400 error. The migration has two parts: adapt the loop to work with a toolset, and replace the old `tools` entry with the computer use toolset `computer_toolset_20260801`.